**Claude Sonnet 5.5 reasoning: five models that can pick it up**

Claude Sonnet 5.5 writes `thinking` blocks that five models besides itself can read when the history is replayed: Claude Opus 5.5, Claude Fable 5.2, Claude Mythos 5.2, Claude Opus 5.6 and Claude Sonnet 5.6. Claude Fable 5.1 is not on that list, and neither is Claude Sonnet 5. Switching the conversation to an unlisted model, including through a server-side fallback to Claude Sonnet 5, makes the Claude API drop the blocks for that call with reason `model_binding_mismatch`. The request itself still succeeds with a 200.